**Prompt cache keeps getting invalidated. System prompt unchanged, model unchanged. The only thing I edit is the `tools` list, once my agent moves from research to writing. Related?**

Yes, that edit is the cause. On the Claude API, adding or removing tools in the middle of a session invalidates the prompt cache, even if the system prompt and model stay the same.

For an agent whose tool needs shift as it works, use tool search for dynamic discovery. Claude searches the available tools and loads the schemas it needs, and those definitions are appended rather than swapped in. Because nothing already in the cached prefix (the unchanged opening portion of the prompt) gets replaced, that prefix is preserved as the agent moves from research to writing.